What Claude received and what a compliance reviewer reads can differ within a single message. Anthropic's servers may insert text intended for Claude, some of which is left out of the exported transcript while the rest may appear without any marking. This can happen in every kind of remote session that a Claude Enterprise organization retrieves through the Compliance API, and the affected messages are those with the `user` role.